After a `409`, the Claude Tag API (beta, Claude Enterprise only) has made none of the changes that you asked for, with two exceptions. First, a setup request might have set the Slack channel up, in which case it returns `slack_channel_set_up_settings_conflict`. Second, on a channel shared across workspaces of an Enterprise Grid, a change to the reply mode might have taken effect. Read the channel to check.